**Q: I remember Sonnet 4, 4.5 and 4.6 each having its own price. Which of the three should I pick to save money?**

Anthropic lists all three at the same rates, so price gives no reason to prefer one. Claude Sonnet 4.6, Claude Sonnet 4.5 and Claude Sonnet 4 each cost, in USD per MTok (million tokens):

- $3 for base input
- $15 for output
- $3.75 for 5-minute prompt cache writes
- $6 for 1-hour prompt cache writes
- $0.30 for cache hits and refreshes

Availability is what separates them. Claude Sonnet 4.5 is retired except on Amazon Bedrock (`bedrock-runtime`). Claude Sonnet 4 is retired except on Claude Models on Google Cloud (Google managed). Claude Sonnet 4.6 is the only one of the three without a retired label.